**An internal flag that changes nothing**

A furniture retailer's backend tags each Claude call as either `supplier` or `storefront`. The developer hoped that this tag could decide which calls have their encrypted prompts and responses written to the company's own bucket, but everything runs through a single workspace.

That bucket arrangement is Enterprise Frontier Safeguards (EFS), which is in beta and provides Zero Data Retention to eligible organizations using Claude's most capable models. On Claude Platform, EFS covers all requests to all models in a workspace once it takes effect, so one workspace can't be partly on it.

Separate workspaces are the way to divide the traffic. The developer configures one workspace for EFS and sends the supplier calls there, while storefront calls use another. Each call picks its workspace through the Developer API key or workspace ID that it sends. EFS is not HIPAA-eligible, so protected health information stays out of that workspace.